**Q: I heard Claude Opus 5.5 can write 300k tokens, so I planned my synchronous Messages API integration around that. A reviewer flagged it. Who's right?**

Your reviewer is. On the synchronous Messages API, Claude Opus 5.5 (`claude-opus-5-5`) has a maximum output of 128K tokens.

The 300k number is real, but it holds only under two conditions together. The work has to go through the Message Batches API, and the request has to include this beta header:

```
output-300k-2026-03-24
```

The larger limit is a beta capability, so factor that into your design. If the long generations can move to batches, there is a price benefit too: Batch API requests on Claude Opus 5.5 get a 50% discount on both input and output tokens. Anything that stays synchronous must fit within 128K output tokens.